A freelance illustrator named Sofia is about to link her Function account to Claude, and one question holds her back for a moment. If she discusses her hormone and thyroid results in a chat, will that conversation become material for training future models?

The answer for this integration is no. Chats that use the Function integration are not used to train Anthropic's models. The integration, shown in Claude as the "Function Health" connector, lets Function members view lab results, ask health questions, and get nutrition plans; it is available to Claude Pro, Max, and Ultra users in the United States.

Sofia can enable it from Settings > Connectors on Claude.ai or the Claude Desktop App and ask about her results there. For the wider picture of how her information is collected, used, and protected, Anthropic's Consumer Health Data Privacy Policy gives the description.